**`system/memory_recall` and `memory_paths`**

The `system/memory_recall` event was added in version 0.2.105 of the Claude Agent SDK for TypeScript, together with a `memory_paths` field on the `system/init` message. Both additions served the same goal: letting SDK renderers, the code that displays SDK output to users, surface memory operations. One is a separate event, and the other is part of `system/init`.